A freelance developer has inherited a client's Zoom integration, and its API calls misbehave in ways that a single status code does not explain: lists come back short, tokens stop working, and event handling looks unreliable. She wants one place to start reading.

The Zoom plugin in Anthropic's knowledge-work-plugins GitHub repository, found under `partner-built/zoom-plugin`, includes a REST API troubleshooting file named `common-issues.md`. It covers three subjects: pagination, token expiry and scopes, and webhooks. Its path inside the plugin is `skills/rest-api/troubleshooting/common-issues.md`.

The file is a complement to `common-errors.md`, which covers HTTP codes and Zoom error codes. If she has a specific code in hand, `common-errors.md` is the file to open. `common-issues.md` also lists `token-scope-playbook.md` as further reading, alongside `common-errors.md`.